Customization, as listed for the Zoho CRM connector in the Claude marketplace, lets Claude change how a user's Zoho CRM is set up. Claude can create custom modules and fields, and it can adjust field properties such as a field's label and its required status. Page layouts can be managed too, which includes activating or deactivating them.